# Code review: a Python event loop for a Claude Managed Agents session

A developer replaced the Claude Agent SDK's `async with ClaudeSDKClient(...)` block with a Claude Managed Agents session (beta, `managed-agents-2026-04-01`). That mapping is correct: both `ClaudeSDKClient` and `query(...)` correspond to `client.beta.sessions.create(...)` followed by an exchange of events. The agent declares a custom tool, `get_weather`, whose function lives in the client. The submitted loop was:

```python
for event in stream:
    if event.type == "session.status_idle":
        break
```

**Comment 1.** Custom tool calls go unanswered. Handle `agent.custom_tool_use` by calling the function with `event.input` and sending `user.custom_tool_result`, with `custom_tool_use_id` set to that event's `id`.

**Comment 2.** Output is discarded. Text arrives as blocks in `event.content` on `agent.message`.

**Comment 3.** Narrow the exit condition: leave on idle only if `event.stop_reason` exists and has type `end_turn`.

The revision opens the stream first and sends the `user.message` inside the `with` block:

```python
with client.beta.sessions.events.stream(session.id) as stream:
    client.beta.sessions.events.send(
        session.id,
        events=[
            {
                "type": "user.message",
                "content": [{"type": "text", "text": "What's the weather in Tokyo?"}],
            }
        ],
    )
    for event in stream:
        match event.type:
            case "agent.message":
                print("".join(b.text for b in event.content if b.type == "text"))
            case "agent.custom_tool_use":
                result = get_weather(**event.input)
                client.beta.sessions.events.send(
                    session.id,
                    events=[
                        {
                            "type": "user.custom_tool_result",
                            "custom_tool_use_id": event.id,
                            "content": [{"type": "text", "text": result}],
                        }
                    ],
                )
            case "session.status_idle":
                if event.stop_reason and event.stop_reason.type == "end_turn":
                    break
```